HTTP 413 Request Too Large (`request_too_large`) from the Claude API is resolved by sending less input, and it is not retryable as sent. The reduction depends on what fills the request. Conversation history can be truncated, images can be compressed or resized, and large documents can be split into chunks. Input over the model's context window is reported differently, as a 400 `invalid_request_error` with `prompt is too long`.